**Code Mode improvements in Claude Code 2.1.332**

Code Mode received several improvements in Claude Code 2.1.332 on November 25, 2026. When a Code Mode session is resumed, Claude is told up front that its earlier script variables are gone. The release also reported three improvements to how Claude works in this mode: confirming before it discards changes in a git worktree, reading artifact files before publishing them, and updating an existing artifact instead of creating a second one.